Membership lookups for a car wash chain fail partway through: the first request from the agent succeeds and the next is rejected by the chain's MCP gateway. The cause is a small cache the developer wrote, which remembers each token's `jti` claim and turns away any it has seen before.

That rule conflicts with how a self-hosted Claude Managed Agents server uses agent identity tokens, the short-lived JWTs that name an agent. The server signs a new token per tool listing or tool call, not per request, and a single listing or call can take several requests that all carry the same token. A receiver should accept a repeated `jti`.

The fix is to drop the cache and keep the checks that belong there: the signature, `iss`, `aud`, `exp`, `iat`, `typ`, `token_use`, and an access rule that allows the `agent_id`.